**Q: I assumed Claude only calls one tool per turn unless I switch something on. My Messages API loop is built that way. Am I fine?**

No, that assumption is wrong. By default, Claude can ask for several tools in one response when the tools it wants don't depend on each other. In a Claude Academy demo recorded in September 2026, Claude Sonnet 5 (`claude-sonnet-5`) requested a project's status, the site weather and a permit's state in a single response. Results may differ on newer models.

Your loop therefore has to handle every `tool_use` block (each one is a tool call) and send back a `tool_result` for each. A loop that answers only the first call leaves the others without results, and the API rejects that request.